At the end of a university hackathon, the organiser writes a Go cleanup script to retire the dozen trial assistants that teams created. The script will not compile, because the delete call he guessed at does not exist.

In the Anthropic Go SDK (anthropic-sdk-go), the beta resource `client.Beta.Bedrock.Agents` has five methods: `New`, `Get`, `Update`, `List` and `Archive`. There is no `Delete` for these agents, so `Archive` is the method his script can use. It takes a context, the agent ID and an `anthropic.BetaBedrockAgentArchiveParams` body, and it calls POST /v1/agents/{agent_id}/archive.

```go
// body is an anthropic.BetaBedrockAgentArchiveParams
agent, err := client.Beta.Bedrock.Agents.Archive(ctx, agentID, body)
```

The value that comes back is a `*anthropic.BetaManagedAgentsBedrockAgent`, the same type that `New`, `Get` and `Update` return, plus an error for the script to check.